A volunteer maintains a newsletter tool for a neighborhood garden club. It calls the Claude API a few times a week, and the monthly bill is about the price of a sandwich. The treasurer asks him to look for savings, and he feels he ought to come back with at least one change.

A cost-optimization pass on the Claude API sizes each applicable lever, such as prompt caching, batch processing or a different model, by its savings ceiling, the most it could save. A lever makes the shortlist only if that saving would repay the paid test runs and the effort needed to validate it. On a bill this small, possibly none does, and the honest shortlist is empty. "Nothing here is worth changing" counts as a successful finding, not a failure, so he reports it plainly with the usage profile behind it.